**I run Claude Code in several repos. How do I keep track of all those sessions in the desktop app?**

Use the sidebar that came with the April 2026 redesign of the Claude Code desktop app. It lists every active and recent session in one place, so you can kick off work across multiple repos and move between sessions as results arrive. To narrow the list, you can filter it by status, by project or by environment. You can also group the sidebar by project, which Anthropic describes as a way to find and resume sessions faster.